**Following the token's region with a global fallback**

A Zoom REST API client can follow the region named in its OAuth token response and still work when none is given. The approach is to use `${tokenData.api_url}/v2` if the response has `api_url`, and `https://api.zoom.us/v2` if it does not. Calls then carry an `Authorization: Bearer` access token and JSON bodies, and a response that is not OK raises an error holding the HTTP status and the response's `message`:

```javascript
throw new Error(`Zoom API ${res.status}: ${err.message}`);
```

This is how the `getZoomClient` Node.js example in the Zoom Plugin for Claude behaves.